Creating new plugins is itself a task that a Claude Code plugin can help with: a meta-plugin was developed for that purpose. Three other areas received plugins of their own, namely Claude Agent SDK development, security guidance, and PR reviews. These installable bundles of Claude Code customizations are the example plugins that Anthropic developed and pointed users to on October 9, 2025.